Runtime DLLs (`.dll`), static libraries (`.lib`) and C++ headers for the Zoom SDK each get their own folder in the Windows .NET quickstart layout, `videosdk-windows-dotnet-quickstart`. They go in `bin/`, `lib/` and `h/` respectively. The Zoom plugin in Anthropic's knowledge-work-plugins repository shows this arrangement in its "SDK Wrappers and GUI Integration" guide, with all three folders placed under `sdk/x64/`.